**Writing a dollar figure as a Managed Agents budget**

To cap a Claude Managed Agents (beta) session at $1.25 USD, convert the figure to US cents, keep it a whole number, and write it as a string: `"125"`. Someone who reads that value as dollars would expect a $125 cap, a hundred times the real one. The string belongs in the budget's `max_list_cost.amount` field, which Java and PHP spell `maxListCost.amount` and C# and Go spell `MaxListCost.Amount`.